# Forum Thread: Giving a Bedrock Agent a Memory Store with Terraform

**Question.** I run Claude Managed Agents on Amazon Bedrock through the beta `anthropics/anthropic` Terraform provider. I started from a teammate's block for Claude Platform on AWS. What should my block look like, and how does my agent get to use a memory store?

**Accepted answer.** Those are separate platforms with overlapping arguments. Both need `aws_region` and `aws_account_id`. Your teammate's block says `platform = "aws"` and adds `workspace_id`, while yours says `platform = "bedrock"`:

```hcl
provider "anthropic" {
  platform       = "bedrock"
  aws_region     = var.aws_region
  aws_account_id = var.aws_account_id
}
```

Declare those two variables, and leave `organization_id` out. Check the rest of the configuration as well, because only the provider's Amazon Bedrock types may be used, and the agent's model has to be an inference profile ID such as `us.anthropic.claude-sonnet-5-5`.

For memory, put this entry in the agent's `tools`. The provider keys tool entries by type, so the toolset name is the key:

```hcl
{ memory_toolset_20261030 = {} }
```

**Follow-up from the asker.** I made those edits and the provider still stops.

**Reply.** See whether `AWS_BEARER_TOKEN_BEDROCK` is exported in your shell. The provider stops when it is, so run `unset AWS_BEARER_TOKEN_BEDROCK` first. Then confirm which identity you are using: on Bedrock, Terraform runs as an IAM role, not an IAM user.